`<smoothly_flowing_prose_paragraphs>` is an example of an XML format indicator: a tag that your prompt tells Claude to wrap around part of its response, with a name that describes the format of that part. Such indicators are a particularly effective way to steer output formatting on current Claude models, including Claude 4.6 and later models and Claude Haiku 4.5. The instruction looks like this:

```text
Write the prose sections of your response in <smoothly_flowing_prose_paragraphs> tags.
```